**I inherited a system prompt full of old brevity rules, and Claude Opus 5.6's output is tough to parse. Should I layer a "write clearly" rule on top?**

Start by deleting instead. When writing from Claude Opus 5.6 is hard to follow, go through the system prompt and remove outdated style rules. A typical one tells the model to drop grammar for the sake of brevity.

Anthropic tested this: without such rules, Claude Opus 5.6 wrote more naturally, and its writing was easier to read.

Roll the cleaned prompt out to new conversations only. Editing a system prompt in the middle of a conversation can fail the prefix check and return a 400 error, so a conversation already under way should get updated instructions in a new message.